**Q: I keep hearing people say "just make a project" in Claude. What actually is a project?**

A project in Claude is a self-contained workspace for one stream of work. It has its own memory, its own chat histories, its own knowledge base of uploaded documents, and its own customized instructions.

People use projects for three main things. The first is storing knowledge that Claude should reference. The second is keeping related chats together around a topic or work area. The third is collaborating with teammates who need the same shared context, which is available on Claude for Work plans (Team and Enterprise). A project named "Product Documentation," for instance, can hold the specifications, the writing instructions and the chats about those docs in one place.